The key findings already written in a paper can be used to locate visuals for its journal figures or graphical abstract. An author working on CRISPR-Cas9 gene editing in plant cells could name the elements to depict (Cas9 protein, guide RNA, the DNA double-strand break, the repair process) and ask Claude for templates covering CRISPR mechanisms and plant cell structures. Claude returns template and icon suggestions by way of the BioRender connector, which needs an active BioRender account.